`scheduler.max_concurrent_turns` is a self-hosted Claude Managed Agents setting to raise when busy servers often delay the runs of scheduled deployments; adding a server is the other remedy. The delay arises when every server is busy. A scheduled run then waits up to 30 minutes, letting people's messages go first, and starts after that. If the schedule comes due several times during the wait, it runs only once.